**Benchmarking Opus 4.7 against Claude Opus 5.5 with an identical request body and no `thinking` field. Is that apples to apples?**

Not as far as thinking goes, because the Claude API treats a missing `thinking` parameter differently by model. On Opus 4.7 and Opus 4.8, leaving it out means no thinking. On Claude Opus 5, Claude Opus 5.5, Claude Opus 5.6 and Claude Sonnet 5.6, leaving it out runs adaptive thinking, exactly as if you had sent `{"type": "adaptive"}`. Your benchmark therefore compares Opus 4.7 without extended thinking against Opus 5.5 with it.

To have both models think, send the parameter explicitly. On Opus 5.5 it is equivalent to omitting the field, and on Opus 4.7 it requests adaptive thinking. In a Python `client.messages.create()` call:

```python
thinking={"type": "adaptive"}
```